``but no `web_fetch` tool was provided`` is the ending of a Claude API 400 error message. It appears when a request resumes a turn that mixed a server tool (here `web_fetch`, which Anthropic runs) with a client tool, but no longer defines the server tool that was waiting to run. Resending the `tools` array from the original request fixes it.